**Per-user cost attribution for Claude Code on cloud providers**

Per-user cost attribution means working out how much each developer's Claude Code usage costs. On Amazon Bedrock, Google Cloud's Agent Platform, and Microsoft Foundry there are three ways to get it:

- **OpenTelemetry**: export metrics from each developer's machine to your own observability stack.
- **A Claude apps gateway**: a self-hosted gateway that attributes usage per user.
- **An LLM gateway**: a proxy that carries all Claude Code traffic and tracks spend per key.

Anthropic's analytics dashboards and the Claude Code Analytics API don't cover usage on these providers.